**POST /v2/chat/users/me/messages in the Zoom Team Chat API**

`https://api.zoom.us/v2/chat/users/me/messages` is the endpoint that the build-zoom-team-chat-app skill, in the partner-built Zoom plugin of Anthropic's knowledge-work-plugins repository, uses to send a message to a channel. It belongs to the Team Chat API, which sends messages as a real authenticated user. The request is a POST with an `Authorization: Bearer ${token}` header, and its JSON body holds `message` (the text) and `to_channel` (the channel ID).

```javascript
// Team Chat API
await fetch('https://api.zoom.us/v2/chat/users/me/messages', {
  method: 'POST',
  headers: { 'Authorization': `Bearer ${token}` },
  body: JSON.stringify({
    message: 'Hello!',
    to_channel: 'CHANNEL_ID'
  })
});
```